Before a Monday meeting, a product manager wants two things about a launch: every to-do on its board and the progress reports teammates have posted about it. A colleague showed him two different ways to fetch the to-dos, and he wonders whether they disagree.

They don't. The asana-api skill's reference in anthropics/claude-tag-plugins states that in the Asana REST API, `GET /projects/{project_gid}/tasks` returns the same rows as `GET /tasks?project=`. The project endpoint is offset-paginated, so a long list arrives in pages rather than all at once. The progress reports come from a separate call, `GET /projects/{project_gid}/project_statuses`, which returns the status updates posted on a project.

```
GET /projects/PROJECT_GID/tasks
GET /projects/PROJECT_GID/project_statuses
```